**Turning off Anthropic's human review for a Claude API Workspace**

Anthropic's human review applies to a new Workspace by default, and switching it off needs Anthropic's approval. An approved organization passes an object with `type` set to `"disabled"`; the other accepted value is `"enabled"`. The object goes in `inference_data_privacy.human_review` of the beta Create Workspace request (`POST /v1/organizations/workspaces`), sent with `efs-2026-10-01` in the `anthropic-beta` header.

```json
{
  "name": "Approved workspace",
  "inference_data_privacy": {
    "human_review": {"type": "disabled"}
  }
}
```